The Citations recipe is a Claude Cookbook resource located at https://platform.claude.com/cookbook/misc-using-citations. It offers guidance on how to ensure the accuracy and explainability of information. For developers building legal summarization with Claude, the topic is relevant because proper attribution is crucial to a legal summary's credibility, and citations make it easier for legal professionals to review and verify what was summarized.